A teaching assistant starts the contest clock and then realises that half the class is still installing things. She is hosting Agent Battle, the workshop in Anthropic's anthropics/cwc-workshops repository where Claude Managed Agents drive Minecraft bots, and scores there only count while the scoring window is open.

The runbook `HOST.md` covers a window opened too early or too late with one remedy: open it again. Clicking **Open window** in the `/admin` panel a second time restarts the clock from now.

This has a cost that she should weigh before clicking. Re-opening drops the scores posted before the new window started, so any student who already put a score on the board under the first window loses it.